A genealogy helper built on Claude Sonnet 5.6 first interviews the user about relatives, and only later should it start operating a browser to look through online archives. Its developer already introduces custom tools partway through chats by sending complete definitions under the `inline-tools-2026-09-15` beta, and plans to do the same here.

That plan has an exception. While the beta lasts, the browser use and computer use tools cannot be supplied as a `tool_definition` inside a `tool_addition` block. Declare the tool in `tools` from the first request instead, with `"defer_loading": True` if it starts hidden, which keeps it out of the model's context until surfaced. When the archive phase begins, add it by reference in a system message, shown here in Python:

```python
{"role": "system", "content": [
    {"type": "tool_addition",
     "tool": {"type": "tool_reference", "name": "<declared tool name>"}},
]}
```